**Q: What should I prepare for on the API credits side before my co-founder and I move from Claude Max to a Team plan?**

Expect to claim the credits again, and expect a wait. Upgrading from Max or Ultra to Team ends the link between that individual plan and your Claude Console organization. The team's monthly API credits become claimable only after the Team plan has been active for 7 days, and a Team owner has to make the claim.

Decide who that will be. The person needs the Primary Owner or Owner role on the Team plan, plus Admin or Billing in the Console organization. They link the organization on claude.ai under **Organization settings > Billing**, in the **API credits** section.